**I have a PostToolUse hook on `Edit|Write` in Claude Code, but it stayed silent when a shell command rewrote my config file. Bug?**

That's expected behavior. `PostToolUse` matches on the name of the tool, so an `Edit|Write` matcher doesn't fire when the file is rewritten by a `Bash` command. It also stays quiet when a process outside Claude Code rewrites that file.

What you want is a hook tied to the file itself, and the event for that is `FileChanged`. It lets you run a hook when a specific file changes on disk, regardless of what wrote it. Move your logic for the config file to a `FileChanged` hook.